Screening a commercial real estate deal and carrying out due diligence on it involve several kinds of paperwork. Five of them, namely rent rolls, T12 operating statements, offering memoranda, loans and leases, are covered by one plugin in the Claude marketplace. That plugin is CREparser Deal Review, and reviewing these deal documents is the job its listing describes.